**What breaks when my laptop prototype meets a flaky network?**

*My Claude Managed Agents demo (TypeScript, one `for await` over `client.beta.sessions.events.stream`, custom tools) runs fine locally. I assumed it would pick itself back up after hiccups.*

The basic streaming loop contains no recovery logic. It has four weak spots:

- A dropped stream isn't handled.
- A process restart isn't handled.
- An error from your tool stops the loop.
- A failed `events.send` stops the loop.

The Managed Agents reference custom tool loop covers all four. It tracks each call's state from the session's own events so that it can reconnect or restart, and it retries failed sends. It requires `@anthropic-ai/sdk` 1.19.0 or later. A tool that was running when the process died runs again under that loop, so make your tools safe to repeat.